**Troubleshooting: an MCP connector tool in Claude takes too long**

*Situation.* You host a remote Model Context Protocol (MCP) server that people add to Claude as a connector. One of its tools starts a report export, and the export sometimes needs more time than Claude allows for a single tool call.

*Find the timeout that applies.* The answer depends on the client. In claude.ai and Claude Desktop, each tool call times out at 240 seconds. In Claude Code, the timeout is configurable with `MCP_TOOL_TIMEOUT`. Adjusting that Claude Code setting addresses Claude Code users, while people on claude.ai and Claude Desktop still face the 240-second limit.

*Restructure the long job.* When a tool launches work that can outlast the timeout, use MCP tasks. With tasks, the server accepts the job and reports the result later, rather than finishing the whole export inside one call. Before you rely on this, confirm where a connector call can become a task for the Claude surfaces your users work in.

*Consider how the finished report is delivered.* If the export produces a file, file transfers are the feature for handing it over. They let a tool return a file to Claude, or receive a user's file from Claude, and the file's bytes travel outside the tool call and its result. Supporting them adds an obligation: from the point your server advertises file transfers, it must also respect the limits on file transfers, in addition to the ordinary size and timeout limits.